The operations chief at a moving company wants customer messages sorted automatically by next month, and the developer is tempted to start writing the prompt today. Nobody on the engineering side has watched the dispatch and support staff work.

Before automating ticket routing with Claude, the crucial first step is to understand the existing ticketing system and investigate how the support team routes tickets now. The developer should ask:

* Which criteria decide the SLA (service level agreement) or service offering that applies?
* Does routing determine the support tier or the product specialist who gets the ticket?
* What automated rules or workflows already exist, and in which cases do they fail?
* What happens to edge cases and ambiguous tickets?
* How does the team set priorities?

The answers matter because the more a developer knows about how humans handle these cases, the better they can work with Claude on the task.